# Design note: handling responses when assigning service account roles

An internal tool assigns workspace roles to service accounts through the Claude API's beta Create Service Account Workspace Member endpoint, `POST /v1/organizations/workspaces/{workspace_id}/service_accounts`. It authenticates with an `org:admin` OAuth access token, since the endpoint takes no Admin API keys. This note records how the tool treats what comes back.

## Success

The endpoint returns a `BetaServiceAccountWorkspaceMember` object. The sample 200 response has six fields:

| Field | Sample value |
|---|---|
| `created_by_actor_id` | `"created_by_actor_id"` |
| `implicit` | `true` |
| `service_account_id` | `"service_account_id"` |
| `type` | `"service_account_workspace_member"` |
| `workspace_id` | `"workspace_id"` |
| `workspace_role` | `"workspace_admin"` |

The tool logs `service_account_id`, `workspace_id` and `workspace_role` from this object as its record of the assignment.

## One call for adding and changing

No separate branch is needed for accounts that were added earlier. For an existing explicit member, the endpoint swaps the current `workspace_role` for the one supplied. The tool therefore shows the operator the requested role before sending, because the earlier role is replaced.

## Failure

The error handler reads the HTTP status first and then `error.details.error_code` in the response body. It has a named case for `sandbox_egress_restricted`, which comes with HTTP 403. It has another for HTTP 400, where the message asks the operator to check whether the workspace is archived, because archived workspaces return that status. Archived service accounts are rejected as well. A fallback case covers the general HTTP errors, which any method of the Claude API can return.